Image uploads in a mobile app have started failing, and the backend developer on duty types one line to @Claude in Slack asking why. One line is enough for `incident-investigate`, a skill of the claude-tag-oncall plugin, which starts from a one-line ask or an alert thread. It restates the symptom, then checks three things in parallel: what changed, where errors concentrate, and the paging history. It proposes a fix and carries that fix out on a person's confirmation, so the developer approves it first. Afterwards it verifies before/after on the same signal. The skill would also have started without his question had an alert been posted: by default it does the first pass on alert posts nobody asked about, after judging that the post is an alert rather than ordinary chat.